**Q: My manager calls Claude Haiku 5.5 a drop-in replacement for Haiku 4.5 and wants our token estimates reused as they are. Safe?**

Neither assumption holds. Code written for Claude Haiku 4.5 can break on Claude Haiku 5.5, so check your requests against the Claude Haiku 5.5 migration guide. The newer model also has a tokenizer that produces more tokens for the same text, which means counts measured on Claude Haiku 4.5 will run low.

For the planning document: Claude Haiku 5.5 launched on October 7, 2026 with the model ID `claude-haiku-5-5`. Anthropic described it as its most capable model tuned for high-volume and latency-sensitive work. It has a 1M token context window and 128k max output tokens.